**AncestralFire: an overview**

AncestralFire is a plugin listed in the Claude marketplace for genealogy and family history. Its listing opens with the line "There's more to your family tree than names and dates," and it describes the plugin's purpose as helping a person get to know their ancestors through their lives, places, stories and primary historical records.

The listing offers three ways in. A user can start free, right in a chat with Claude, by naming 1–2 grandparents, and that route needs no external accounts. Someone who already has family data can bring a GEDCOM file instead, and a FamilySearch tree is an optional source as well.

Two items appear under "What's included." The first, spelled Ancestralfire with a capital A, is a connector, the piece that links Claude to an outside service, and it connects to mcp.ancestral-fire.com. The second is written in lowercase as ancestralfire. Its description covers anything about the person's own family, family history or genealogy, which takes in ancestors, grandparents, parents and relatives, along with the family tree and how to start or grow one.

The three spellings are easy to confuse: AncestralFire is the plugin as a whole, Ancestralfire is its connector, and ancestralfire is the component described by the family topics it handles.